**Handing review and test writing to existing agents (Python SDK)**

Code review goes to one existing agent and test writing to another, while a `claude-opus-5-6` agent coordinates. That coordinator can still define inline (unsaved) agents and start dynamic workflows, because `multiagent_20261001` leaves both on by default; the type is unavailable on Amazon Bedrock. In Claude Managed Agents (beta), the Python method that builds it is `client.beta.agents.create`:

```python
lead_agent = client.beta.agents.create(
    name="Engineering Lead",
    model="claude-opus-5-6",
    system="You coordinate engineering work. Delegate code review to the reviewer agent and test writing to the test agent.",
    tools=[{"type": "agent_toolset_20260401"}],
    multiagent={
        "type": "multiagent_20261001",
        "subagents": {
            "type": "enabled",
            "predefined_agents": [
                {"type": "agent", "id": reviewer_agent.id},
                {"type": "agent", "id": test_writer_agent.id},
            ],
        },
    },
)
```